**When Claude writes a script in the sandbox, can I pull its source text out of the API response? What about later edits?**

Yes to both. File operations from the Claude API's code execution tool arrive as `server_tool_use` blocks named `text_editor_code_execution`, each followed by a `text_editor_code_execution_tool_result` block. Read `input.command` to see which operation ran:

- `view` comes with `path`.
- `create` comes with `path` and `file_text`, where you'll find the text written to the file.
- `str_replace` comes with `path`, `old_str`, and `new_str`, giving the text before and after an edit.

An edit call looks like this:

```json
{
  "type": "server_tool_use",
  "id": "srvtoolu_01E6F7G8H9I0J1K2L3M4N5O6",
  "name": "text_editor_code_execution",
  "input": {
    "command": "str_replace",
    "path": "config.json",
    "old_str": "\"debug\": true",
    "new_str": "\"debug\": false"
  }
}
```